**Per-message effort: supported models**

Per-message effort, the beta feature that changes Claude's effort level mid-conversation through a system message, works on the Claude API with ten models:

- `claude-fable-5-2` and `claude-fable-5-1`
- `claude-mythos-5-2` and `claude-mythos-5-1`
- `claude-opus-5-6`, `claude-opus-5-5` and `claude-opus-5`
- `claude-sonnet-5-6` and `claude-sonnet-5-5`
- `claude-haiku-5-5`

Claude Fable 5 is not supported. Some cloud platforms offer the feature on only part of this list.